# Reference: where the API key exception stops for Console Admin API keys

**Allow API keys to perform sensitive actions** is a Claude Console setting that lets API keys send Admin API requests normally reserved for access tokens. Its reach depends on the key type. Because a Console Admin API key belongs to neither a user nor a service account, three groups of requests remain unavailable to it while the setting is on.

Paths start after `https://api.anthropic.com/v1/organizations`, apart from the user profile path, which is shown in full.

| Group | Requests |
| --- | --- |
| Setting a workspace's External Storage or human review | `POST /workspaces` or `POST /workspaces/{workspace_id}`, with `inference_data_privacy` |
| Adding, changing, or deleting an OpenTelemetry destination | `POST /telemetry_destinations`, `POST /telemetry_destinations/{destination_id}`, `DELETE /telemetry_destinations/{destination_id}` |
| Changing which workspaces a destination covers | `POST` or `DELETE` on `/telemetry_destinations/{destination_id}/workspaces/{workspace_id}` |
| Setting encryption keys or buckets for Claude Models on Google Cloud (Google managed) | `POST /providers/google/projects/{project_number}/data_controls`, `POST /v1/user_profiles/{user_profile_id}/providers/google/data_controls` |

The two OpenTelemetry rows form a single group.

**What to send instead.** An access token is the first choice for all three groups. It needs the `org:admin` scope, except for the user profile request, where the token needs `user:developer` or `workspace:developer`. For a tool that can only be configured with an API key, the substitute is an organization-scoped personal key or service account key, used while the setting is on.